**Clean shutdown for a Python webhook handler running self-hosted Managed Agents work**

*When I redeploy, can I just let the process die? Some sessions have memory stores attached.*

Cancel the running work first and wait for it. Cancellation gives each in-flight work item the chance to upload changed memory files and remove its store directories before the process exits. For self-hosted Claude Managed Agents workers (beta), track tasks in a set and await a routine like this from your host's shutdown hook:

```python
import asyncio

inflight: set[asyncio.Task[None]] = set()


async def shutdown() -> None:
    for task in inflight:
        task.cancel()
    await asyncio.gather(*inflight, return_exceptions=True)
```

Whenever the handler creates a task for queued work, register it with `inflight.add(task)` and attach `task.add_done_callback(inflight.discard)` so that completed tasks leave the set.